`cma-server-keys` is the documented name of the Kubernetes Secret that holds the server API key and encryption key for self-hosted Claude Managed Agents. With `earlierNames: true` in the server values file, on a deployment first installed at 0.15.0 or earlier, that Secret is `cma-onprem-server`, so its ending differs as well as its prefix. The other two Secrets change only the prefix: `cma-server-db` (the database password) is `cma-onprem-db`, and `cma-server-upstream` (the inference provider's credential) is `cma-onprem-upstream`.